**The effort level: lower it for cost, restore it for quality**

Effort is a Claude Platform setting, chosen per request, that trades cost for intelligence. When spending is too high and results are already acceptable, try a lower effort level while keeping the same model. When results fall short, check whether effort was reduced earlier and put it back if so. If it was never lowered, move to the next model tier up and run that model at its default effort.